Handler code that expects a full description of a Claude Managed Agents session in an incoming POST from Anthropic will find only IDs, because the payload is thin. The request carries an HMAC signature, it reports a transition in session state, and it goes to the HTTPS endpoint that was registered in the Console. This push-style mechanism is the Managed Agents webhook.